The "Streaming structured outputs" guide for the Claude API covers models later than Claude 5.5 and no others. The note on citations with web search in the main "Structured outputs" guide has the same limit. Neither describes Claude Mythos Preview or a model with a version number of 5.5 or lower, such as Claude Opus 5.5. One known difference is that those earlier models stream structured outputs in smaller pieces than later models do.